**`availableModels` and a custom model option in Claude Code**

`availableModels` is Claude Code's model allowlist, and when it is set, it must include the ID from `ANTHROPIC_CUSTOM_MODEL_OPTION`. If the ID is left off, Claude Code filters the custom entry from the `/model` picker and rejects a `--model` selection of it, as it does for any other excluded model. Adding the ID can have a side effect. A custom ID that embeds a family name, such as `my-gateway/claude-opus-5-5`, counts as a specific entry for that family and disables the family's wildcard, so list the versions that you intend to keep selectable too.